A Claude Managed Agents session is what runs an agent that `ant apply` has created or updated. The `ant apply` command, available in version 1.30.0 or later of the `ant` CLI, turns files in a repository into Claude API resources such as agents and environments, and it records their IDs in the lockfile `claude-lock.json`. Running one of those agents is the next step: you start a session, and you can do that either from the `ant` CLI or from an SDK.